`file_id` identifies a file uploaded through the Files API; its value is the `id` returned by the upload. In a Claude Messages API request, it goes in a `document` block's `source` with `"type": "file"`. With citations enabled, this works for both plain text and PDF files. In the Python SDK, with `file_id` already set:

```python
import anthropic

client = anthropic.Anthropic()

cited_response = client.messages.create(
    model="claude-opus-5-6",
    max_tokens=1024,
    messages=[
        {
            "role": "user",
            "content": [
                {
                    "type": "document",
                    "source": {"type": "file", "file_id": file_id},
                    "citations": {"enabled": True},
                },
                {"type": "text", "text": "Summarize this document."},
            ],
        }
    ],
)
print(cited_response)
```